**`tool_input["target"]` for `left_click`**

`tool_input["target"]` tells a Python handler where the `left_click` member of the Claude API's browser use tool should click. When its `type` is `"ref"`, `target["ref"]` holds an element reference that came from `read_page` or `find`. Otherwise the target is a viewport coordinate given by `target["x"]` and `target["y"]`.

```python
def click(target):
    if target["type"] == "ref":
        return f"clicked {target['ref']}"
    return f"clicked at ({target['x']}, {target['y']})"
```

This stub only returns text, and a real handler performs the click through your browser automation.